A treasury analyst at a manufacturing firm watches several markets at once: copper prices, the euro, bond markets and central bank news. His question is whether one news feed reachable from Claude could span all of them, or whether he would get stock headlines only.

The MT Newswires plugin in the Claude marketplace addresses this. According to its listing, the MT Newswires MCP server, the component that supplies the plugin's news, delivers real-time, low-latency financial news across five areas: equities, fixed income, commodities, FX and macroeconomics.

Those areas line up with the analyst's watch list. Copper falls under commodities, the euro under FX (foreign exchange), bonds under fixed income, and central bank news under macroeconomics. Equities are covered as well. The terms "real-time" and "low-latency" are the listing's claims about how quickly the news arrives.